Strings are not the only thing an MCP (Model Context Protocol) tool can send back. Five content types appear in the tool-design reference of Anthropic's `build-mcp-server` skill, which belongs to the `mcp-server-dev` plugin: `image` for screenshots, charts and diagrams, `audio` for TTS output and recordings, `resource_link` as a pointer the client fetches later, embedded `resource` for inlined content, and plain text. The last of these is the default, is named `text`, and is written as follows:

```
{ type: "text", text: string }
```